A nutritionist asked an AI tool to back up her meal-planning startup idea and to estimate the market. She received supporting evidence and a large number, and she now feels she has done her homework.

Anthropic's Founder's Playbook warns about this under the name loss of objectivity, one of its Idea stage challenges, and says "confirmation bias now comes with a research engine". Confirmation bias here means finding support for what one already believes. The Playbook's claim is that AI follows the founder's direction. Asked to validate an idea, it will find supporting evidence. Asked to size the potential market, it will find the number that makes the TAM look fundable.

The result, it says, is that a founder who isn't asking hard questions can build an elaborate, well-researched-looking case for a bad idea faster than ever, while feeling fully confident that this is due diligence.